A developer who maintains a shared Terraform module wants it to report tool permission rules for a Claude Managed Agents agent. She is unsure whether custom tools and MCP server tools need separate handling.

The options have the same shape in each place. In the `anthropic_beta_agent` data source of Anthropic's Terraform provider (`anthropics/anthropic`, public beta), these three attributes offer identical choices:

- `tools.custom.permission_policy`
- `tools.mcp_toolset.configs.permission_policy`
- `tools.mcp_toolset.default_config.permission_policy`

Each one has three read-only nested attributes: `always_allow`, `always_ask` and `auto`. The nested schemas of those three list no fields of their own, so there is nothing deeper for her module to read under them. One difference is documented for custom tools: their `permission_policy` can be absent when none was set, which means `always_allow`.